A developer at a stargazing-tour company knows which model, instructions and tools his itinerary helper should have, but his first draft gives the model as a bare string. He needs the correct shape for defining the helper in Terraform.

The Anthropic Terraform provider (beta) uses `anthropic_beta_agent`, a Claude Managed Agents resource that bundles a model, a system prompt and tools. Its `model` argument is an object with an `id` field:

```hcl
resource "anthropic_beta_agent" "assistant" {
  name = "quickstart-assistant"

  model = {
    id = "claude-opus-5-6"
  }

  system = "You are a concise, careful assistant."

  tools = [
    {
      agent_toolset_20260401 = {
        configs = [
          { web_search = { enabled = false } },
          { web_fetch = { enabled = false } },
        ]
      }
    },
  ]
}
```

Here `agent_toolset_20260401` is the built-in toolset, and `configs` adjusts individual tools. A `description` argument can be added as well. His organization needs access to Claude Managed Agents.